**App Store subscriptions and the Claude Team upgrade**

A Claude Pro, Max, or Ultra subscription purchased through the Apple App Store can't be upgraded to a Team plan in place. The order of steps is fixed: cancel the iOS subscription through your Apple ID settings first, then start the Team upgrade. A refund for the App Store subscription needs to be requested from Apple directly, which is done at reportaproblem.apple.com.